`search_result_index` is a field on `search_result_location` citations in the Claude Messages API that identifies which `search_result` block was cited. It is 0-based and counts every such block in the order it appears in the request, whether the block sits in a user message or in a tool result. A pre-fetched result in the first user message is index 0, and a result that a tool returns afterward is index 1.